Where does Sealed Safety Data go before your own Amazon S3 bucket takes over? It might go to Anthropic-managed storage, unless the workspace is an existing Claude Platform workspace on Legacy Zero Data Retention (ZDR) receiving its first bucket, in which case Anthropic keeps no more than it would on Legacy ZDR. The same pending period explains why `slab/` or `safeguards-data/slab/` may show no new objects although setup worked. Don't take the Claude Console's word as proof of delivery: in the Enterprise Frontier Safeguards beta, **Storage destinations** can mark the bucket **Active** before objects arrive.